Two clients can read the same Claude Managed Agents (beta) session while only one of them gets live text previews. The other receives buffered events alone if its stream request left out the opt-in, which applies to each connection and not to the session. Previews also stay absent when the turn ran without touching the thread that the client is streaming; `GET /v1/sessions/{session_id}/threads` reveals the thread that did run. The opt-in to check on the request is the `event_deltas[]` query parameter, which enables `event_start` and `event_delta` events.